Environments get a rate limit group of their own in Claude Managed Agents (beta), and it applies to all operations on them: create, retrieve, update, list, delete and archive alike. An organization may send 60 requests per minute to these endpoints, with at most 5 concurrent. That concurrency cap has no counterpart in the groups for Agents, Sessions and Vaults, which list request-per-minute limits but no maximum concurrency.